# Briefing: Credentials and Licensing for the Claude Code Base Action

**Subject.** The Claude Code Base Action (`anthropics/claude-code-base-action@beta`) runs Claude Code in GitHub Actions workflows. This briefing summarizes what its README says about credentials and license terms.

**The central rule.** API keys are never to be committed directly to a repository, and GitHub Actions secrets are always to be used instead. A reviewer who finds `anthropic_api_key: "sk-ant-..."` in a workflow file is looking at an exposed key. The pattern the README marks as correct is `anthropic_api_key: ${{ secrets.ANTHROPIC_API_KEY }}`.

**Scope of the rule.** The README applies it to all sensitive values, naming API keys, access tokens and credentials. It further recommends that short-lived tokens always be used when possible.

**Cloud providers.** Amazon Bedrock and Google Vertex AI require OIDC (OpenID Connect) authentication, which the README's examples perform in a step that precedes the Claude Code step. Those steps also draw on secrets. For Bedrock, the AWS role comes from a secret, while the region (`us-west-2` in the example) is written in the file:

```yaml
- name: Configure AWS Credentials (OIDC)
  uses: aws-actions/configure-aws-credentials@v4
  with:
    role-to-assume: ${{ secrets.AWS_ROLE_TO_ASSUME }}
    aws-region: us-west-2
```

For Vertex AI, both the workload identity provider and the service account are read from secrets:

```yaml
- name: Authenticate to Google Cloud
  uses: google-github-actions/auth@v2
  with:
    workload_identity_provider: ${{ secrets.GCP_WORKLOAD_IDENTITY_PROVIDER }}
    service_account: ${{ secrets.GCP_SERVICE_ACCOUNT }}
```

**License.** The project is released under the MIT License, with the details in its LICENSE file.